Each month an account manager loses afternoons to pulling numbers together for client review meetings, while the support team beside her has no hours left for larger projects. Impel, which builds AI for automotive dealers and OEMs, addressed both with Claude, according to Anthropic's case study. Impel's account reps once hand-assembled every monthly dealer business review, spending 3 to 4 hours on each. Prep now takes about 30 minutes, or 85% less time, because Claude drafts each brief straight from Snowflake and surfaces the moments worth spotlighting. That helped the team deliver close to 1,000 reviews in a single week, a company record. In support, reps handle 20% more cases with Claude-based triage agents that read open cases against account history and draft resolution notes. The reclaimed time goes to migrations and strategic projects.